To finish a rollout faster, an airline's crew-systems engineer uses a thread pool to open one rostering plugin to pilots, cabin crew, dispatch and ground staff at the same moment. Two of the four calls fail with a server error, even though the job is far below any rate limit.

In the Plugins API for Claude Enterprise organizations, an installation setting controls who can use an organization-owned plugin, either for the whole organization or for one group. It is written with:

```http
POST /v1/organizations/plugins/{plugin_id}/installation_settings/{target}
```

Installation-setting writes for the same plugin should go out one at a time. When several arrive together, some can be answered with `503` and the header `x-should-retry: true`. This behavior is separate from the rate limits. The two failed writes are safe to send again after a second or two, and replacing the thread pool with a sequential loop addresses the cause.